**How to run `oauth_exchange` on Kubernetes**

This procedure applies to a self-hosted Claude Managed Agents server installed with its Kubernetes chart, where the model gateway accepts short-lived tokens. The `oauth_exchange` supplier fetches a signed assertion from a callback that you build and trades it at your OAuth token endpoint for an access token.

1. Decide how the server authenticates to the callback. Set `assertion.auth` to `type: mtls` with `cert_file` and `key_file` for a client certificate, or to `{ type: bearer_file, token_file: /etc/callback/token }` for a bearer token that the server loads from a file.

2. Create a Kubernetes Secret that holds the certificate files and any client secret. Give its name to the chart in `server.extensionFiles.secretName`.

3. Write the credentials block in the settings file, starting from this shape:

```yaml
inference:
  credentials:
    supplier: oauth_exchange
    assertion:
      url: "https://app.example.com/assertion"
      auth: { type: mtls, cert_file: /etc/callback/client.pem, key_file: /etc/callback/client.key }
    exchange:
      token_url: "https://login.example.com/oauth2/token"
      grant_type: "urn:ietf:params:oauth:grant-type:jwt-bearer"
```

4. Replace the `/etc/callback/` certificate paths. On Kubernetes, `cert_file`, `key_file`, and `secret_file` should point at the files' paths under `/run/cma-server/extension-files/`.

5. Restart your servers and read the server log. A line with the message `upstream credential resolved` means that the server found a credential for the provider. On a server that uses Amazon Bedrock, for instance, it reads:

```text
level=INFO msg="upstream credential resolved" provider=bedrock
```

That line says nothing about whether your account has a particular model enabled. A model that is missing becomes visible only as a `session.error` on the first turn that uses it, so a clean startup log should be followed by a real turn.